When more than one credential is present, which one does a Claude SDK client use on Claude Platform on AWS? A documented credential precedence order answers that. It is one part of a setup that also covers SigV4 auth, short-term API keys, region requirements and a `workspace_id`. These details belong to the `AnthropicAWS` client. They are documented for Claude Platform on AWS specifically, apart from the material on Claude in Amazon Bedrock, which uses a different client.